A DevOps engineer at a game studio wrote his approval rules, pushed them to a feature branch, and opened a few test pull requests. None of them reflect what he wrote.

Claude Approvals reads policy files from the default branch, so a policy on a feature branch isn't in use yet. He needs to save the file as `.claude/approvals.yml` in the repository's root and merge it into the default branch. Its rules apply once it's merged.

His studio prefers the longer YAML extension, and that works too: Approvals reads `.claude/approvals.yaml` where the `.yml` file is absent. If a `.claude/approvals.yml` exists in the same place, the `.yaml` file isn't the one that is read.